**Writing an alert for Claude Managed Agents sessions that exhaust their budget. What's the reliable condition to check?**

Check for `stop_reason: budget_reached` on the idle session. The other dependable signal is the 400 that comes back when you send a `user.message` to a session at its cap.

Avoid comparing the reported `list_cost` (the session's spend at public list rates) with the cap. That figure is rounded to the nearest cent and can sit up to half a cent above or below the exact amount, while enforcement compares exact amounts. With a $20.00 cap, an exact cost of $19.997 is reported as $20.00 even though the cap hasn't been reached, so your alert would fire on a session that is not yet paused.